**Tool outputs missing from an activity log**

Mei maintains an activity log for a research assistant built on Claude Managed Agents (beta) on Amazon Bedrock. The log reads a thread's live events, but some outputs from the agent's built-in tools never show up. Her code looks only for `agent.tool_result`.

The filter is too narrow. On the Stream Session Thread Events endpoint (`GET /anthropic/v1/sessions/{session_id}/threads/{thread_id}/stream`), the result of a built-in tool call can arrive as a `user.tool_result` event or as an `agent.tool_result` event. A client has to handle both types.

In Python, with each streamed event already parsed from JSON into a dictionary, her check becomes:

```python
TOOL_RESULT_TYPES = {"user.tool_result", "agent.tool_result"}

def is_tool_result(event: dict) -> bool:
    return event["type"] in TOOL_RESULT_TYPES
```

Her log now records a built-in tool's result whichever of the two event types carries it.